Office Agents is where a Claude Enterprise organization administrator sets the OpenTelemetry collector for Claude for M365, the Claude add-ins for Excel, PowerPoint, Word, and Outlook. In the Claude admin console, the path is Organization settings, Data and privacy, Monitoring, Office Agents. It offers three settings: `otlp_endpoint` for the collector's base URL, the required `otlp_protocol`, and the optional `otlp_headers`, which holds authentication headers in `key1=value1,key2=value2` format.